When a macOS prompt asked whether Claude Duet could use his microphone, a language tutor declined without thinking. Now he wants to talk to Claude aloud and needs to reverse that choice.

These permissions belong to macOS. It asks the user before Claude Duet for Mac sends notifications or uses the microphone, camera, photos, location, calendars, or reminders, and the answers can be changed later in System Settings.

There are two places to look: System Settings > Privacy & Security and System Settings > Notifications. The tutor opens Privacy & Security to change the microphone choice for Claude Duet. If he later wants to turn the app's alerts on or off, he does that under Notifications.